Late on a Thursday, Kwame has finished a bug fix and wants it live on Render. Afterwards he needs to check on that release and look back at earlier ones, preferably from the AI app where he has been working.

Render's official MCP server handles both halves of this job, because it can trigger deploys and inspect them. In the Claude marketplace it is listed as the Render connector, and three of its tools concern deploys:

```
trigger_deploy
list_deploys
get_deploy
```

As the names indicate, `trigger_deploy` starts a deploy, `list_deploys` lists deploys, and `get_deploy` fetches one. Kwame makes these requests in natural language, and they apply only to the Render workspace that he has chosen.